**If three of my Claude Code hooks match the same event, which one runs first?**

I've set up several hooks in Claude Code and assumed they execute top to bottom, the way I listed them in my settings file. Can I count on that order?

**Answer:** No, because they don't run one after another. A hook is a user-defined action, usually a shell command, tied to an event. Claude Code fires these events at specific points in its lifecycle, such as before a tool call or when a session begins. Each time an event fires, every hook that matches it runs in parallel. Write each hook so that it works on its own and never waits on a result from a sibling hook attached to the same event.